**Q: First time doing this. I've got a file on my machine that I'd like a Claude Managed Agents session to use. How do I send it to Anthropic?**

Upload it with the Files API, which manages files for use as session resources in Managed Agents. Over HTTP, the upload operation is `POST /v1/files`. With the TypeScript SDK, the method is in the beta namespace and takes an object containing your file:

```ts
await client.beta.files.upload({ file });
```

In this snippet, `file` stands for the file you are sending. To see what you have uploaded, use the List operation without its `scope_id` filter, which returns all files uploaded to your account.